`egress.swap_header_names` (`CMA_EGRESS__SWAP_HEADER_NAMES`) lists the request headers where the egress gateway of a self-hosted Claude Managed Agents deployment can insert a credential's value. The default is `Authorization`. A list that you write takes the place of the default and doesn't extend it, so put `Authorization` in your list as well. Like the other gateway settings, it can be set only with `egress.gateway_enabled: true`.